**Worked example: four requests to the retiring Intuit QuickBooks plugin**

Suppose a small-business owner has the Claude marketplace plugin "[Retiring] Intuit QuickBooks" connected before it stops working in January 2027. The plugin bundles skills, named capabilities whose descriptions say when Claude should use them. The requests below are matched to skills according to those descriptions.

*First request: "how's my business doing?"* This broad question is one that the `business-health-check` description names. The skill pulls together several Intuit QuickBooks app reports into a single business health briefing.

*Second request: a comparison with similar companies.* The owner wants to see the business against industry peers. Because the figures come from the connected QuickBooks account, `industry-benchmark` applies, and it uses that account's financial data. Had the owner typed in numbers from somewhere else, the skill's condition would not be met, since it is meant only for numbers from the connected account.

*Third request: "create an invoice from my email thread".* A customer has agreed to a job by email. The `email-to-estimate-invoice` skill converts the thread into a QuickBooks invoice that is ready to send. It can produce an estimate from a thread as well.

*Fourth request: "remind about invoice".* An earlier invoice is unpaid. The description of `chase-overdue-invoices` says Claude should always use it for this request. The skill sends a payment reminder, with a tone matched to the aging of the invoice.